`mcp_servers` is the Update Agent body parameter that sets an agent's MCP (Model Context Protocol) servers in the Claude Managed Agents beta. Sent to `POST /v1/agents/{agent_id}`, it fully replaces the existing list. It holds a maximum of 20 servers, and their names must be unique. Every server must be referenced by an `mcp_toolset` in the agent's resulting `tools`, and unreferenced servers are rejected. An empty array or `null` clears the list, while omitting the parameter preserves it.